A clinic scheduling bot expected three tool calls from Claude: look up a slot, book it and send a reminder. The response held only the lookup, and in a streamed run the booking block began but never closed.

The bot uses strict tool use (`strict: true` on tools), part of structured outputs on the Claude API, which holds tool inputs to their schemas. Its response ended with `schema_enforcement_failed`, a stop reason available on models later than Claude 5.5. At that stop, a strict call that fails to match its schema is omitted, and so is every call following it. Calls that came earlier can remain, which explains the surviving lookup. When streaming, the failed call's block can be left open.

The bot should run none of these calls and discard the response. Tools should execute only when the stop reason is `tool_use`.